**Dropping `compact-2026-09-04` once the summary exists**

*My wrapper attaches beta flags per call. The plan is to add the compaction flag when I ask for a summary and leave it off ordinary chat turns afterwards. Sound right?*

That plan covers only half of the requirement. On-demand compaction, the Claude Platform beta in which your application asks Claude to summarize a conversation, needs the `compact-2026-09-04` beta header in two places. One is the request that asks for the summary. The other is every subsequent request whose messages include the signed `compaction` block, which is the summary plus signature that the API returned. Since that block sits at the front of the history after you compact, the ordinary turns that follow need the header as well. In the Python SDK, pass this on each of those calls:

```python
betas=["compact-2026-09-04"]
```